**I'm writing an admin tool that sets up ticket types for Zoom Events. What can `zoom_events_ticket_types:write:admin` actually do?**

That classic OAuth scope is described as "View and manage event ticket types", and the classic scopes reference in the Zoom plugin (anthropics/knowledge-work-plugins) associates five APIs with it. Three act on ticket types themselves: Create an event ticket type, Update ticket type for an event, and Delete a ticket type. The remaining two change registration questions at different levels: Update registration questions for an event, and Update registration questions for ticket type. Despite the word "View" in its description, none of its listed APIs is a listing call. List ticket types appears under `zoom_events_ticket_types:read` and `zoom_events_ticket_types:read:admin`.